Marta runs a logistics software company that has grown to serve many markets, yet pricing exceptions, vendor approvals and hiring decisions still wait on her reply. She suspects she is slowing the company down but cannot say where. Anthropic's Founder's Playbook for building an AI-native startup recommends an exercise for this at the Scale stage, when a company moves from thousands of users toward millions. The founder has Claude produce a bottleneck map, meaning a list of every workflow, decision and approval currently routed through the founder. The founder then asks Claude to extrapolate what happens to each item if they are unavailable for a week. According to the playbook, the workflows that stall are the ones where the founder is still hands-on enough to derail progress. Marta can compare those against her list of things only she should be doing.